A security review for an upgrade of self-hosted Claude Managed Agents from 0.17.0 or earlier should cover both people signing in and agents presenting tokens. People outside your organization might gain entry, or the server might fail to start, unless roles are limited for a shared issuer such as GitHub Actions or Google. On the agent side, any service that verifies agent tokens needs rules written for the new claims, or tokens pass a deny rule on `sub`.